**Is `agent-memory-2026-07-22` an add-on or a swap?**

*Saw this value in a teammate's pull request for our Claude Managed Agents app. I figured it stacks on top of the main Managed Agents header. True?*

It's a swap. The beta header `agent-memory-2026-07-22` enables Memory Stores in Managed Agents, which is in beta. On memory store endpoints it replaces `managed-agents-2026-04-01`, the value that enables features such as Agents, Sessions and Vaults. A memory store request should carry only this:

```
anthropic-beta: agent-memory-2026-07-22
```

Stacking the two on a memory store request returns a 400. The swap is limited to memory store endpoints: attaching a memory store to a session is a session call and keeps `managed-agents-2026-04-01`. With the Anthropic SDK, `client.beta.memory_stores.*` calls get the memory header automatically.